**A compile error in exit-reason handling after upgrading to 0.3.234**

TypeScript code that compiled against an earlier Claude Agent SDK for TypeScript may fail to compile after moving to version 0.3.234 if it has an explicit `case` branch for one particular exit reason. That release dropped an unused member from the `ExitReason` type. Nothing changed at runtime, because the SDK had never emitted it. The dropped member is `bypass_permissions_disabled`.

```ts
case 'bypass_permissions_disabled': // compile error from 0.3.234
```